Priya tests software for a publisher's editing tool, and she is writing a check on what leaves the application when an editor asks a second question. The tool uses the Anthropic API from Python. An editor requests a one-line summary of a chapter, gets Claude's reply, and then asks for a shorter version. Priya needs to know what the second outgoing request ought to contain.

It should hold three messages at once in the `messages` parameter of `client.messages.create`, the call that sends a request to Claude: the original user question, Claude's reply marked with the `assistant` role, and the new user message. All three travel together because the Anthropic API stores nothing from the first exchange. If her check finds only the request for a shorter version, Claude has no summary to shorten.